**My `MessageDisplay` hook accumulates chunks until the last batch. Will it break under `claude -p` or the Agent SDK?**

It should work unchanged. In an interactive Claude Code session, `MessageDisplay` runs once per batch of completed lines as an assistant message streams. In non-interactive runs, including Agent SDK queries and `claude -p`, it runs once per assistant message, after the message completes. That single call has `index` (the zero-based batch position) set to `0`, `final` (the last-batch flag) set to `true`, and the entire message in `delta`.

A hook that collects `delta` text for each message ends up with the same total text in both modes. Use `final` as the end-of-message signal, because an interactive final batch has an empty `delta` when the message ends on a newline.